**Read/write call classification: start dates per surface**

Read/write call classification in Get Connector Usage (`GET /v1/organizations/analytics/connectors`, a Claude API endpoint for Claude Enterprise plans with the `read:analytics` scope) sorts connector tool calls into `read_call_count`, `write_call_count` and `unclassified_call_count`. It is forward-only, and each surface has its own first day: Claude in Office from 2026-05-29, Claude Code from 2026-05-30, claude.ai from 2026-06-01 and Cowork from 2026-06-02. Calls made by Cowork clients that predate annotation forwarding land in `unclassified_call_count`.